`activity_types[]=org_security_control_attestation_updated` is the query filter that restricts the Compliance API Activity Feed to Security posture activities. Add it to `GET /v1/compliance/activities` and the response contains only activities of that type, which report changes to attestations (people's recorded statements about security controls). With `curl -G`, the filter is passed like this:

```bash
--data-urlencode "activity_types[]=org_security_control_attestation_updated"
```

Each returned activity shows the same string in its `type` field.